**Shortest working Python to count a local PDF plus a prompt?**

Read the file as bytes, base64-encode it, decode the result to a UTF-8 string, and place it in a `document` block beside a `text` block. This example calls Claude's token counting endpoint for Claude Opus 5.6:

```python
import base64
import anthropic

client = anthropic.Anthropic()

with open("/path/to/document.pdf", "rb") as pdf_file:
    pdf_base64 = base64.standard_b64encode(pdf_file.read()).decode("utf-8")

response = client.messages.count_tokens(
    model="claude-opus-5-6",
    messages=[
        {
            "role": "user",
            "content": [
                {
                    "type": "document",
                    "source": {
                        "type": "base64",
                        "media_type": "application/pdf",
                        "data": pdf_base64,
                    },
                },
                {"type": "text", "text": "Please summarize this document."},
            ],
        }
    ],
)

print(response.json())
```

The response holds the estimated total in `input_tokens`, for example `{ "input_tokens": 2188 }`; your number depends on the document. Keep the source as base64, because this endpoint doesn't support `url` or `file` document sources. The Messages API's PDF requirements apply to the file.